**Q: What are the `qm_` scopes in Zoom's classic OAuth list, and which APIs go with them?**

They belong to the QualityManagement group, and there are four. `qm_evaluations:read` and `qm_evaluations:read:admin` are both described as "Read evaluations". `qm_interactions:read` and `qm_interactions:read:admin` are both described as "View interactions". The Zoom plugin's `classic-scopes.md` reference, in Anthropic's `knowledge-work-plugins` repository, gives only those names and descriptions and lists no associated APIs for any of the four. That sets them apart from the neighbouring Phone and Recording scopes, such as `recording:read`, which come with API lists.